**Design note: a "today" dashboard for a Claude Console organization**

The dashboard has two panels, tokens and dollars, and Claude Platform serves them best from different endpoints.

*Token panel.* It reads the legacy Admin API report `GET /v1/organizations/usage_report/messages` with `bucket_width=1h`, and `1m` is the finer alternative. The lag is roughly 30 minutes, and the bucket in progress stays invisible until it closes. A `1d` width is unsuitable because it ends at the most recent UTC midnight. In this report `limit` counts buckets: hourly reads default to 24 and allow 168, while minute reads default to 60 and allow 1,440. The client follows `next_page` for as long as `has_more` is true. It may page quickly, but it polls about once a minute.

*Dollar panel.* The legacy `GET /v1/organizations/cost_report` was rejected because it is daily, stops at the last UTC midnight and excludes Priority Tier costs. Same-day spend exists only on `GET /v1/organizations/analytics/cost`, in the Usage and Cost Analytics API (beta). Its data tends to land within 4 hours, with 24 hours as the outer limit. The panel therefore prints the response's `data_refreshed_at`, the point where complete data ends, beside the figure.

*Drawing the spend chart.* The query sets `time_bucket_width=1h`, an `ending_at`, `order_by=time` and `order=asc`. Analytics rows are otherwise ranked largest first by `order_by`, and time ordering without `order=asc` starts at the newest bucket. Hours with no activity have no row, so the chart code fills those gaps itself, and only for hours before `data_refreshed_at`.